**Thinking in Managed Agents**

Managed Agents on Claude Platform always runs with thinking, the feature that lets Claude reason through a problem before answering. Managed Agents sets the thinking configuration on its own, and the agent definition has no `thinking` field. This differs from the Messages API, where a request can carry a `thinking` parameter and, on models that accept it, use `{"type": "disabled"}` to turn thinking off.